**New to the desktop version of Claude Code. In the terminal I learned `claude mcp add` and `/plugin`. What do I use instead in the app?**

For MCP servers, the Code tab in Claude Desktop gives you two options. The Connectors UI covers local and SSH sessions. Alternatively, use the configuration files that local Desktop sessions share with the CLI: servers in `~/.claude.json` or `.mcp.json` work in both. For plugins, the app has a Plugin manager UI.

The CLI equivalents are what you already know: the `claude mcp add` command or a `.mcp.json` file for MCP servers, and the `/plugin` command for plugins.